**Can I paste the same JSON into a macOS profile or the Windows registry?**

*My Claude Desktop on third-party (3P) model settings work from our Linux managed file. I assumed I could copy that JSON unchanged to our Macs and Windows PCs.*

The values carry over, but the format depends on how you deliver them. Plain JSON like this is the form that the Linux managed file and a bootstrap server response use:

```json
{
  "inferenceModels": [
    { "name": "claude-sonnet-5", "maxEffort": "high" }
  ],
  "defaultModelEffort": "medium",
  "alwaysStartWithDefaultModel": true
}
```

For a macOS profile or the Windows registry, keep the same values but encode them according to the **Value types** rules for Claude Desktop on 3P configuration. Check those rules before you deploy to either platform.